**Helper script and OTLP headers helper script in Claude Code**

**Helper script** and **OTLP headers helper script** are two Enterprise Admin Console fields that name scripts for Claude Code in the terminal to run. The first is on the **Connection** page, and the second is on the **Telemetry & updates** page. Claude Code checks each script before it runs it. A computer applies these two fields only if it accepts the organization's commands.